**Questions and Answers on Moody's Credit MCP**

*What does Moody's Credit MCP do?*
Its Claude marketplace listing says that it powers AI applications and analytics workflows, supplying the GenAI-ready data and research that comprehensive credit analysis needs.

*What is it meant to be used for?*
Six uses are listed. They are credit analysis, risk management, relationship management, ratings advisory, investment research and market analysis.

*What does the credit analysis use involve?*
A user accesses comprehensive credit risk data and research in order to assess creditworthiness. The same material serves to compare risk across issuers and across instruments.

*How is the risk management use described?*
It is described as monitoring credit risk, and the listing names two means of doing so: forward-looking measures and scenario analysis.

*How many tools does Moody's Credit MCP have?*
The listing shows 15 tools, in this order: `findEntity`, `getEntityPeers`, `getEntityCreditOpinionSummary`, `getEntityCreditUpgradeDowngradeFactors`, `getEntitySectorOutlook`, `searchAllDocuments`, `getEntityCountryProfile`, `searchEntityEarningsCall`, `getEntityRatings`, `searchEntityDocuments`, `getEntityCreditOpinionOutlook`, `getEntitySwot`, `getEntityEsg`, `getEntityScorecard` and `searchNews`.

*Which tool names mention a credit opinion?*
Two of them do: `getEntityCreditOpinionSummary` and `getEntityCreditOpinionOutlook`.

*Which tool names mention documents?*
There are again two, `searchAllDocuments` and `searchEntityDocuments`. The other search tools are `searchEntityEarningsCall` and `searchNews`.